Every message to an equipment-rental shop's assistant must produce a reservation record, so the developer stops relying on prompt wording and requires the function call outright. Afterwards each request is slightly larger, by the same amount every time.

Requiring a call on the Claude API is done with `tool_choice`, and that setting also determines the size of the system prompt the API adds automatically to enable tool use. Moving from `auto` or `none` to `any` or `tool` adds 120 tokens on four models:

| Model | `auto`, `none` | `any`, `tool` |
| :--- | :--- | :--- |
| Claude Opus 5 | 286 | 406 |
| Claude Haiku 5.5 | 286 | 406 |
| Claude Opus 4.8 | 290 | 410 |
| Claude Sonnet 5 | 354 | 474 |

If the shop runs one of these, the developer adds 120 tokens per request to the forecast. The counts assume at least one tool and exclude tool definitions, `tool_use` blocks and `tool_result` blocks.